An IT administrator, Tomás, runs an in-house ticketing tool that staff reach through a connector his team added to Claude themselves. Staff grumble about confirming every jump from the tool's panel to the company wiki, and he goes looking for a place to mark the wiki as trusted.

For his setup there is no such place. The panel is an MCP App, and its `ui/open-link` requests trigger Claude's **Open external link** confirmation modal. Declaring trusted destinations that open immediately, with no modal, is available only to connectors published in the Connectors Directory. Custom connectors and locally configured servers can't declare an allowlist. As long as the ticketing tool stays a custom connector, web links from it show the modal, so Tomás's team should build the panel to work well with the confirmation step in place.